Marisol works in the treasury team of a regional bank and uses Claude for much of her analysis. She wants to run calculations on the bank's assets and liabilities from Claude instead of rebuilding each formula herself, so she looks for a ready-made add-on.

The Claude marketplace at claude.com lists a plugin for this kind of work, called Pyvar Alm. It includes one skill, `pyvar-alm`, which runs pyvar's 33 ALM (asset-liability management) and balance-sheet functions. The skill runs them on the live pyvar.com API, so that single skill is her route to all 33 functions.

To get it, Marisol opens the listing at https://claude.com/marketplace/plugins/pyvar-alm, finds `pyvar-alm` under "What’s included", and selects "Add to Claude", which opens in a new tab.